**How to choose a preserved-thinking test for each deployment**

Preserved thinking invalidates a Claude thinking block when the conversation before it has been edited. The usual test replays traffic with `drop_block`, an opt-in setting that drops failing blocks and reports them in the response. Whether that test fits depends on where and how you call Claude.

**1. Confirm that the controls exist.** If a platform does not offer them, the opt-in test is unavailable there. Recover from a 400 caused by the check with strip-and-retry: strip the thinking and resend the request, making sure the strip is recorded and persisted.

**2. Check the model's default.** Enforcement is on by default for Claude Fable 5.2, Claude Mythos 5.2 and the 5.6 models, and for Claude Mythos 5.1 on the Claude API, Vertex and Foundry. On these, sending just the beta header does not avoid the 400. On other models, a request that omits the `drop_block`/`error` field can pass with edited history and show no drops and no error.

**3. Be explicit in batches.** With the field unset, the Message Batches API never fails an item for this reason and returns no diagnosis header. Failing blocks are dropped, or on some models can be let through. Choose `"error"` when a failed item is the signal you need.

**4. Count the right entries.** The metric for history edits is `prefix_binding_mismatch`. A second check shares the response: when a conversation moves to a model that cannot read an earlier block, you get `model_binding_mismatch`. Those entries are expected and unbilled, have not produced a 400 in any test so far, and do not indicate a bug in your harness. Report them separately, since the reasoning is still gone.